A vendor ships a field-inspection assistant that each customer runs in their own Amazon Bedrock account on Claude Fable 5.1. The app swaps old photos for short captions in earlier turns. A utility that began using Claude on Bedrock in October 2026 reports 400 errors, while a long-standing customer sees none.

Editing earlier turns invalidates Claude Fable 5.1's thinking blocks, and edited history might or might not return a 400. On Bedrock and Vertex, the start date matters: accounts and projects that first used Claude there on or after August 31, 2026 get the 400. Earlier ones might or might not, so the older customer's clean record is no guarantee.

Enforcement scope is also decided per model, so a test on one model says little about another. The dependable fix is to stop altering earlier turns.